**Q: Where exactly does `httpx2.alias_httpx()` go, and what does it buy me? New to this and upgrading to `anthropic` 1.x.**

Put it at the top of your application's entry point:

```python
import httpx2

httpx2.alias_httpx()
```

The `anthropic` Python SDK 1.x uses `httpx2` in place of `httpx`, and the alias serves two purposes in that upgrade. First, it is the alternative to rewriting your `httpx` imports to `httpx2`. Second, it covers tools that work by patching `httpx`: mocking libraries such as `respx`, `pytest-httpx` and `vcrpy`, and instrumentation such as OpenTelemetry and Sentry.

Picking between the alias and import edits is the project owner's decision, so check with them if that isn't you.